**Q: My Azure VM gets a managed identity token just fine, but exchanging it with the Claude API returns a `401` that says only "Authentication failed". I left the issuer's lifetime at its default. Can I make Azure hand out shorter tokens?**

Fix this on the Anthropic federation issuer, the record that represents your Entra tenant in Workload Identity Federation. Set `max_jwt_lifetime_seconds` to `86400`.

Azure issues managed identity tokens with up to 24 hours between the `iat` and `exp` claims. It caches each resource's token for that window and offers no way to force an early refresh. The issuer's default limit is 1 hour, which rejects those tokens. The exchange then fails with an opaque `401` `authentication_error` whose message is `Authentication failed`, which matches what you see.